Spend limits is the name of the first of two resources in Claude Enterprise's Spend Limits API; the second is spend limit increase requests. Of the API's eight endpoints, four belong to spend limits. They read each member's effective limit (the one that actually applies) and period-to-date spend, and they set or clear a per-user override.

```
GET    /v1/organizations/spend_limits/effective
GET    /v1/organizations/spend_limits/{spend_limit_id}
POST   /v1/organizations/spend_limits
DELETE /v1/organizations/spend_limits/{spend_limit_id}
```